# Questions and Answers: Where Things Are After Claude Code 2.1.277

**How do I sign out or copy a reply in the VS Code extension?**
The panel menu has a Sign out row, with `/logout` in the typed command menu. Responses carry a Copy response button, and `/copy` can be typed.

**Where can I stop a background shell in VS Code?**
Type `/tasks` to open the agent map. It lists background shells and other running tasks, each with a Stop.

**Can archived VS Code sessions be restored together?**
Yes. The Archived sessions group has an "Unarchive all" action.

**Does VS Code show session cost?**
Cost and token usage appear in the Account & usage dialog and the session manager where plan limits do not apply: Vertex, Bedrock, Foundry and API key.

**Why is Fable greyed out in `/model`?**
On the Anthropic API, Fable is always listed, and it is greyed out only when your organization's settings disable it.

**How do I learn that an installed plugin has a newer version?**
Running `claude plugin install` on it reports when the marketplace offers one and names `claude plugin update`.

**Why can't I edit an organization environment from the Code tab?**
In Claude Code on the web, on Team and Enterprise plans, it opens there as a read-only summary. Editing is under Admin settings → Cloud environments. The picker separates Personal from Organization environments, and admins can share a personal one with the organization.

**What happened to the admin setting called "Web"?**
It was relabeled "Cloud sessions".

**Can Claude Tag use Pylon's EU host?**
Admins can point the Pylon credential preset in Claude Tag access bundles at it.